Whether a money conversation with Claude can be used for model training depends on where it happens. Outside the Personal Finance hub, the person's privacy settings decide, and inside the hub Anthropic doesn't train on it. Bank figures that show up in a chat remain in the history until that chat is deleted, with Anthropic's data retention practices still applying. Other parties handle the data too: Claude's hosting providers, and the bank-connection network Plaid under Plaid's own privacy policy and terms. Personal Finance is a US-only beta for Pro, Max, and Ultra subscribers.